**I've run Google Ads for years. I take it Windsor.ai for Paid Media can set bidding targets and geo settings too, not only daily spend?**

That's right. Beyond budgets, the plugin can set bidding strategies in Google Ads, along with target CPA (cost per acquisition), target ROAS (return on ad spend) and max CPC (the maximum cost per click). It also sets locations, languages and ad schedules. These settings appear among the Google Ads changes in the plugin's Claude marketplace listing, which states that Claude asks you to confirm each change, so a new target CPA or location setting comes to you for confirmation.